**`TextBlock.Citations` in the Anthropic Go SDK**

`Citations` is a field on `anthropic.TextBlock`, the response type for a block of text in the Anthropic Go SDK for the Claude API. When a request contains `search_result` blocks (text the developer retrieved) and Claude cites them, this field holds the cited text. Every `TextBlock` has its own `Citations`, so code reads the field block by block while looping over `response.Content`.

```go
for _, block := range response.Content {
    switch variant := block.AsAny().(type) {
    case anthropic.TextBlock:
        fmt.Println(variant.Text)
        fmt.Println(variant.Citations)
    }
}
```